**On-call runbook: classifying how a Claude Messages API stream ended**

Work through these checks in order when a streamed response looks short or broken.

**1. Did the request enable Resumable Messages?** This feature is in beta and applies only to requests that turn it on. If it was not enabled, skip to check 4.

**2. Did the stream hit `max_tokens` or the server timeout?** With Resumable Messages enabled, such a stream ends with a stop reason. Open the `message_delta` event, which is where the resumption token is delivered. If a token is present, resume the stream with it. The server timeout does not always end this way, because in some cases it produces a `timeout_error` instead.

**3. Did the failed request itself send a resumption token?** When the stream fails on a request that carried a token, send that request again with the same token.

**4. Did the request use structured outputs or strict tools?** An interrupted stream of this kind is never continued from its partial output. Throw the output away and send the request again.

**5. Was it an ordinary interruption?** Use capture-and-resume: keep the content that arrived, send a continuation request, and stream the rest starting from the most recent text block. On Claude 4.6 and later the partial response goes in a user message with an instruction to continue, and on Claude 4.5 and earlier it goes at the start of an assistant message.

**6. Did the stream complete?** The application still has to handle the `stop_reason` value. It appears in the `message_delta` event:

```sse
event: message_delta
data: {"type":"message_delta","delta":{"stop_reason":"end_turn","stop_sequence":null},"usage":{"input_tokens":10682,"cache_creation_input_tokens":0,"cache_read_input_tokens":0,"output_tokens":510,"server_tool_use":{"web_search_requests":1}}}
```